A single Boolean is the payload for three live transcription events in the Zoom Video SDK for Web. The Zoom plugin's guide, found in Anthropic's knowledge-work-plugins repository, assigns captions being enabled or disabled to `caption-enable`, a language locked by the host to `caption-language-lock`, and captions disabled by the host to `caption-host-disable`. Its lock handler turns off the app's language selector, using an app-defined helper, when the value is true.

```javascript
client.on('caption-language-lock', (isLocked) => {
  if (isLocked) {
    // Host has locked the transcription language
    disableLanguageSelector();
  }
});
```